**When a teammate asks Claude Tag to pull up a Jira ticket, I assume Atlassian's audit log shows that teammate's name, since they made the request. Is that right?**

No. Atlassian records the call under the dedicated Atlassian account you created for Claude, for example `claude@yourcompany.example.com`. Claude Tag's **Jira & Confluence** connector calls the Jira and Confluence HTTP APIs with that account's email address and API token, and it is not a member's personal claude.ai connector. A fetch of a Jira issue or a Confluence page through it therefore lands under the dedicated account. When you test a new Atlassian Cloud connection by asking Claude to read one issue or page, search the audit log for that account's activity.